**Q: A colleague taught me that prompts must spell out every behavior individually or the model will miss some. Is that how I should write for Claude Fable 5?**

For most behaviors, no. Instruction following in Claude Fable 5 has improved enough that a brief instruction steers it without naming each behavior. Take verbosity: rather than separately forbidding long root-cause explanations, option surveys and narrating code comments, one short brevity instruction works just as well. Checkpoints in long-running workflows are similar. A sentence or two telling Claude Fable 5 to pause only for destructive or irreversible actions, real scope changes, or input that only the user can give covers the ground without a catalog of cases.